Adoption of an on-demand `compaction` block (Claude API beta `compact-2026-09-04`), the moment the summary replaces the summarized messages, switches off three kinds of setting that lived in those messages:

- text instructions given in `role: "system"` messages;
- tool changes made with `tool_addition` or `tool_removal` blocks, except when the block carries a `tool_changes` field;
- a per-message effort level.

The loss concerns settings located inside the summarized range of the conversation.